**`readOnly`, `toolsets`, and `toolPolicy` on the local GitHub connector**

`readOnly`, `toolsets`, and `toolPolicy` are fields of the `managedMcpServers` entry that limit what Claude can do through the built-in GitHub connector in Claude Desktop on third-party inference. They run from broadest to most specific. `readOnly` removes every write tool from the server, so Claude never sees them. `toolsets` selects which github-mcp-server tool groups are registered. `toolPolicy` locks the approval state per tool.

```json
{
  "name": "GitHub",
  "server": "github",
  "clientId": "YOUR_APP_CLIENT_ID",
  "toolsets": "context,repos,issues,pull_requests",
  "readOnly": true
}
```